The `routings` tab of the claude-for-manufacturing consolidated dataset, which normally holds one row per part, revision and operation, is absent when no routing source exists. In that case the report names it as missing, following the contract's rule that no routing data is a named gap. The tab is not written empty, because an empty `routings` tab would read as "this part has no operations," which is false.